**Q: What exactly does the payroll-prep skill check timesheets for?**

The payroll-prep skill in Anthropic's small-business plugin calls anomaly flagging its core step. Each flag names the person, the date and what specifically looks wrong. Claude checks for:

- missing punches and shifts with no clock-out
- overtime above the person's normal pattern, with both numbers shown
- zero hours for someone who normally works
- hours well above what the schedule called for
- rate changes since the last run
- duplicate or overlapping entries
- PTO taken beyond the available balance
- someone paid last period who is missing from this one
- a new person who appears with no hire record

The full check lives in the skill's file `reference/anomaly_rules.md`.